# How to save an SSH environment in the Claude Desktop Code tab

An SSH environment makes Claude run on a remote machine you connect to over SSH, such as a dev container, a cloud VM, or a server of your own. Saving one adds an entry to the environment selector that remembers the location and the folders Claude works in, so later sessions can begin there. Saved SSH environments are part of the Code tab's current layout; if they are missing, check which layout you have.

**1. Open the New environment dialog.**

* If the prompt box sits in the middle of the window, use the folder menu, which is the first control beneath the box. Should **Open a folder** appear, select it, pick your project folder, and open the folder menu again. Then go to the **Environments** submenu and select **New environment**. If you haven't started a session yet, start one in any folder first so the submenu appears.
* With the prompt box in any other position, open the environment selector and select **New environment** at the bottom of its menu.

**2. Choose SSH.** The **Runs on** dropdown offers **Your computer**, **SSH**, and **Cloud**. Some dialogs show **Local**, **SSH**, and **Cloud** tabs instead. Select **SSH**, then choose a connection and a folder on the remote machine.

**3. Save.** Select **Create environment** or **Add environment**.

Before leaving a long job running on that host, keep one behavior in mind. A running SSH task can go on while Desktop is disconnected, but with a Claude account it can stop when the sign-in expires.